**Q: A management team told us they could pilot an AI tool, but "first we'd need to" sort out a few things. I suspect that disqualifies it as a quick win under the `ai-readiness` skill. Does it?**

It does. One of the three gate questions in the `ai-readiness` skill, part of the private-equity plugin in Anthropic's anthropics/financial-services repository, asks whether a use case can be piloted in 30 days with one team, one workflow and off-the-shelf tooling. The skill states that if the answer starts with "first we'd need to...", the use case is not a quick win. Because any no on a gate question produces a "Wait" rather than a "Go", the company would be marked Wait, with a note on what unblocks it.